"One home per item" is a writing rule in the handoff report template of the `oncall-handoff` skill, from the claude-tag-oncall plugin in anthropics/claude-tag-plugins. The template has both an Incidents part and an "Alerts and pages" part with a table of monitors and their counts. Under this rule, an alert that belongs to an incident is counted under that incident and is not counted a second time in the alerts table.